`claude_duet` is the `product_surface` value that identifies Claude Duet sessions in the Compliance API. Claude Enterprise organizations get these sessions from the remote session endpoints, and the coverage is in beta. The `updated_at` field of a Claude Duet session may stay the same while new messages are added, so the transcript should be fetched again periodically.